# `stop-hook-nudge.sh` prompts once, even when the push fails

`stop-hook-nudge.sh`, the reference Stop hook for Claude Code self-hosted sessions, runs when Claude finishes responding and asks Claude to commit and push outstanding work. It prompts at most once per turn. When the commit or the push then fails, the hook doesn't prompt again and the turn still ends. To diagnose the failure, open the session, find the error that git reported, and fix what the error names. Self-hosted environments, which run cloud sessions on your own infrastructure, are in public beta on Team and Enterprise plans.